**For a check on one grade's standard, looking backward at prerequisites should be enough, right?**

No, the k12-check-for-understanding skill (anthropics/k12-teacher-skills) requires both directions when the Learning Commons Knowledge Graph connector is available:

```
find_standards_progression_from_standard(caseIdentifierUUID, direction="backward")
find_standards_progression_from_standard(caseIdentifierUUID, direction="forward")
```

Here `caseIdentifierUUID` is the identifier stored when the standard was resolved. The results carry the coherence map. According to the skill, that map, and not the bare list of standard codes, is what grounds every routing of a student response toward prior-grade or on-grade follow-up.